Finding new leads by reviewing identified visitors to a website and the forms submitted there is a task that can be done in Claude, according to one marketplace listing. So is running marketing workflows with a user's connected tools and business data. The listing that makes both claims is for Ploy, an AI marketing platform offered as a plugin in the Claude marketplace.